**Q: So we get a STOP from the privacy-legal triage. What then? Does Claude always hand us a way around it?**

Not always. For a STOP result, the use-case-triage skill in Anthropic's claude-for-legal repository has Claude name the specific privacy policy commitment or principle in conflict and lay out what would have to change. Option A is to redesign the activity so that it doesn't create the conflict. Option B is to update the privacy policy to cover the processing, which requires a review of whether the update is itself consistent with lawful basis. The skill then adds a limit: "Don't offer a path forward if there isn't one." When the processing simply can't be reconciled with stated commitments or lawful basis, Claude is told to say so.